The `thinking` and `output_config` effort parameters of a Claude API pre-warm should copy the real traffic's values when that traffic uses adaptive thinking. A pre-warm is a `max_tokens: 0` request that writes the prompt cache in advance. In this Python SDK example, the real requests use adaptive thinking with high effort, so the warm-up sends both:

```python
client.messages.create(
    model="claude-opus-5-6",
    max_tokens=0,
    thinking={"type": "adaptive"},
    output_config={"effort": "high"},
    system=[{
        "type": "text",
        "text": SYSTEM_PROMPT,
        "cache_control": {"type": "ephemeral"},
    }],
    messages=[{"role": "user", "content": "warmup"}],
)
```